**Q: I set Tool access to On demand in one Claude chat last week. That's an account-wide preference, so all my chats use it now, correct?**

No. Claude's tool access mode, which controls how your connectors (connected services) are loaded, is set per conversation. Your On demand selection applies only to the chat where you made it. To use that mode in another conversation, choose it there: click the "+" button in the lower left corner of the chat or type "/", mouse over "Connectors," then "Tool access," and select the mode. You aren't locked in either, since you can change the selection at any time.